Before rolling out Claude Desktop on third-party (3P) to a marketing team, an IT administrator hunts through the app's settings for a switch that lets staff look things up online. His company runs inference on Microsoft Foundry, and he finds nothing to turn on.

No such setting is needed. In Claude Desktop on 3P, Web Search is a server-side tool: the inference provider executes it, and the desktop app does not. This provider-native search is available on Google Cloud's Agent Platform, Microsoft Foundry (on both hosting options), the Anthropic API, Claude Platform on AWS, and Claude Models on Google Cloud (Anthropic managed).

On these providers, any setup happens with the provider, if the provider requires some, and the search backend is the provider's own. Amazon Bedrock differs, since it has no native Web Search, and a gateway offers it only under certain conditions.